Work can change region or gateway route when an administrator drops its model from the configuration and nothing suitable remains. Claude Desktop on third-party (3P), from version 20.10192.0, looks for a same-family model of the same version or newer among the IDs it's allowed to switch to. When that search finds no replacement, region matching no longer applies. A task that ran on `eu.anthropic.claude-opus-5` then moves to the first entry of `inferenceModels`, the default model, even if that entry's ID points somewhere other than `eu.anthropic.`.